Six years by default, 30 days where HIPAA readiness is enabled, or the organization's custom conversation retention period when a finite one is set: these are the possible lifetimes for a transcript of a session on a user's machine, such as Claude Code in the terminal. Claude Enterprise organizations retrieve such records from the Compliance API as local session transcripts.